Some of what Claude Code runs escapes Bash sandboxing: hooks, local MCP servers, web tools like WebSearch, and commands typed after `!` can all run outside it. The sandbox's limits on file writes and network hosts don't apply there. If you want to limit those tools and commands too, place Claude Code (local mode) in a container or virtual machine that has a network allowlist.